**Q: If I list a tool in my eval case's `allowed_tools`, Claude gets it, right? Also, can I remove tools or add system instructions?**

Listing isn't granting. In a Claude Code `claude plugin eval` case (v2.1.269 or later), `allowed_tools` (default `[]`) states which tools the case wants. It can't widen access past the read-only set; those tools need `--allow-tools` on that run. A mod in the plugin can still allow a call beyond a grant, unless Claude Code's built-in guard blocks it.

To take tools away, put exact built-in tool names in `disallowed_tools`. For extra instructions, `append_system_prompt` adds text to the end of the system prompt of the child session that runs the case.

```markdown
---
allowed_tools: [Read, Glob, Grep, Skill]
disallowed_tools: [Agent, TaskStop]
append_system_prompt: Keep replies short.
---
```